# Design note: what to script with the Admin API in Claude Enterprise

A Claude Enterprise organization that manages spend limits across many groups can move its cost-control work into scripts with the Admin API. Typical jobs are automating the review of increase requests, flagging members who are close to their limits, and surfacing usage that is changing rapidly.

**Where the requests come from.** Members get an in-product notice as they approach their spend limit. Once they reach it, they can click "Request more usage", which sends an increase request to admins without their leaving Claude.

**What a script can read and change.** The API reads each member's effective limit and month-to-date spend. It can set a per-user override or clear one.

**What stays in the console.** Group limits, seat-type limits, org-level limits and pooled group budgets (one budget shared by a group) are configured in Organization settings. A design should assign those changes to a person working in settings. This matters because usage in a pooled group can pause when the pool runs out, even for a member who is still under their own limit.

**Related endpoints.** The user-management endpoints, currently in beta for Enterprise organizations, create groups, add or remove members, and read custom roles. For project tags (beta), which label projects so that spend can be viewed by tag, the API can list tags, add values to a tag's list, and set a project's tags.

**Alerts that already exist.** Admins receive spend-threshold alerts at 75% and 90% of an org-level limit, which leaves time to raise the cap before anyone is blocked mid-task. Pooled group budgets alert billing admins separately at 50%, 75%, 95% and 100% of the pool.